**How to steer Claude with prompt examples for a high-throughput task**

These steps follow reference answers in the evaluation set of the Claude Cookbook's Retrieval Augmented Generation guide, published July 2, 2024. The model advice applies to the Claude 3 models of that period.

**Step 1: Pick the model.** Targeted marketing and sales forecasting are high-throughput tasks. Among Claude 3 models, Claude 3 Sonnet gave the best balance of intelligence and speed for that kind of work.

**Step 2: Draft the prompt.** Write the instructions by hand or start from the prompt generator, a tool that Anthropic released on May 10, 2024 and made available through the Developer Console.

**Step 3: Add examples.** Samples of the wanted output serve three purposes in a prompt to Claude. They reduce misinterpretation of the instructions, they enforce a consistent structure and style, and they guide Claude toward the desired result. A marketing prompt might read:

```text
Write one email subject line for the customer segment given.

Segment: customers who bought hiking boots last month
Subject: Socks built for your new boots

Segment: customers who browsed tents but did not buy
Subject: Still picking a tent? Compare three side by side

Segment: customers who bought a camping stove
Subject:
```

The instruction alone leaves length and tone open. The two samples show a short line tied to the segment's behavior, in a fixed layout.

**Step 4: Check a batch.** Read a set of outputs and compare their structure and style with the samples. Where they drift, revise the examples so that they show the intended form more clearly.